**Does a skill's file list include its own `SKILL.md`?**

A developer describing an Agent Skill on a Model Context Protocol server might list only the supporting files, since the entry's top-level address already names `SKILL.md`, the main instruction file. The example in the Skills Extension proposal SEP-2640 (2026-04-23, kept as a Final historical record) includes both: the 3871-byte `SKILL.md` and a 962-byte email example, each with a shortened digest. This is the `refunds` entry of a `skills/list` result:

```json
{"uri": "skill://acme/billing/refunds/SKILL.md",
 "frontmatter": {"name": "refunds", "description": "Process customer refund requests per company policy", "license": "Apache-2.0"},
 "resources": [
   {"uri": "skill://acme/billing/refunds/SKILL.md", "digest": "sha256:b2c3d4e5...", "size": 3871},
   {"uri": "skill://acme/billing/refunds/examples/email.md", "digest": "sha256:c3d4e5f6...", "size": 962}
 ]}
```